A new plumbing franchise connects its Claude organization to a job-report writer, receives a confirmation email promising that charges are now flowing to its account, and then finds that its first reports fail.

The email promised too much. In Linked billing (Claude Platform OAuth, beta), a customer's organization can link before Anthropic is able to bill it, for example before it has billing set up. A successful code exchange, where the back end redeems the approval code at `auth.claude.com`, shows that a connection exists and no more.

The product's message after the exchange should therefore say that the franchise is linked and shouldn't say that billing is active. When a customer-billed request can't be charged, the Claude API refuses it and never bills the operator instead. The code `user_profile_not_billable` can point to an organization that can't be billed.